**Two projects are starting on Claude Platform on AWS: a service our platform team will audit through AWS, and a throwaway script on my laptop. One auth method for both?**

They fit different methods. For the service, use Signature Version 4 (SigV4) request signing. It is the primary, enterprise-native path on Claude Platform on AWS, and it integrates with the AWS IAM policies, roles and auditing that your team already has.

For the laptop script, an API key is a reasonable alternative. Keys can be used instead of SigV4 for simpler integration paths, specifically local development and scripts. The principal using the key still needs the same IAM permissions as a SigV4 caller, plus `aws-external-anthropic:CallWithBearerToken`.